Normally a single Messages API call is enough: Claude issues commands, the API executes them on the server, and the output reaches Claude before the response returns, with nothing for the application to run. The pattern shifts when Claude also calls one of your own client tools, say a weather lookup. The sandbox call is then returned with its result missing, and you receive that result in a later response after submitting `tool_result` blocks for your tools. This is how the Claude API's code execution tool handles results.